`caller.type` and `caller.tool_id` are the two fields describing the origin of a `tool_use` block produced by code execution in the Claude API's programmatic tool calling, where Claude's code calls tools. `type` is the code execution tool version, and `tool_id` is the `srvtoolu_...` ID of the code execution call. The block also has its own `toolu_...` `id`, the tool's `name` and its `input`. The feature requires `code_execution_20260120` or later.

```json
{
  "type": "tool_use",
  "id": "toolu_abc123",
  "name": "query_database",
  "input": { "sql": "<sql>" },
  "caller": {
    "type": "code_execution_20260120",
    "tool_id": "srvtoolu_xyz789"
  }
}
```